A startup keeps all its accounts in Google Workspace. Its operations lead, Camila, wants only the engineering group to sign in to Claude Code through the company's server, but no group membership arrives when someone logs in.

Claude apps gateway signs developers in with Google Workspace when `oidc.issuer` is `https://accounts.google.com`. Google's id_token, the token describing the signed-in user, doesn't carry groups. To use group-based `allowed_groups` or group-based `managed.policies`, Camila must configure `oidc.google_groups` in `gateway.yaml`.

If she leaves `oidc.google_groups` unconfigured, she can work from email domains instead. The option `oidc.allowed_email_domains` gates membership, deciding who gets in, and `managed.policies.match.email_domain` assigns policies. Since Camila wants to admit one group and not a whole domain, `oidc.google_groups` is the setting that fits her case.